The operations engineer at a travel-booking chatbot vendor is writing a runbook for an AWS account change and wants a way back if a Claude model stops responding afterward. The change sets the Amazon Bedrock data retention mode to `none`, a step in offering zero data retention (ZDR) to eligible end customers. In that mode, Bedrock blocks any model that would store requests or responses.

Her runbook should record the current mode before anything is changed, so that it can be set again. On the `bedrock-runtime` endpoint, this AWS CLI command prints it:

```bash
aws bedrock get-account-data-retention --region us-east-1
```

The saved value is needed if a later test request returns a `ValidationException` about the retention mode. She would then restore the earlier mode and contact her Anthropic account team. The step applies in each AWS region that she uses, and only in accounts that have ZDR.